`response.parsed_output` holds the parsed result of a structured outputs request in the Claude API's Python SDK. Structured outputs makes Claude's reply follow a JSON schema, and the attribute is read on the response from `client.messages.parse()` when that call was given a Pydantic class as `output_format`.

```python
from pydantic import BaseModel

client = Anthropic()

class Classification(BaseModel):
    category: str
    sentiment: str

response = client.messages.parse(
    model="claude-opus-5-6",
    max_tokens=1024,
    output_format=Classification,
    messages=[{"role": "user", "content": "Classify this feedback: Great product, but the delivery was slow."}],
)

print(response.parsed_output)
```